**Q: We're comparing models for our own support product. Why did Gradient Labs settle on Claude, and did they look at alternatives?**

Gradient Labs evaluated multiple AI models before choosing Claude to power the majority of its customer support platform for financial institutions. In Anthropic's case study, Dimitri Masin of Gradient Labs pointed to "Claude's ability to generate more natural, human-like, and authentic responses compared to other models." That quality made Claude the company's primary choice for three jobs: response formulation, intent classification (analyzing a query to determine the appropriate response path), and reasoning over the Gradient Labs knowledge graph. The comparison with other models is Masin's own assessment.